**Q: My project has a `CLAUDE.md` a few directories up. My understanding is that it won't end up in the context of the commerce-agents shopping agent when I use `shopping_agent_sdk`. Can you confirm?**

Confirmed. In this Claude Agent SDK runtime, the function `make_options`, which builds the SDK options, stops the Claude Code CLI from loading any `CLAUDE.md` above the working directory. The same function also controls how shoppers' messages are handled: it sets `verbatim_prompts` and turns file mentions off, so the CLI sends user text to the model unchanged. The package's README lists both among the differences from the Messages API runtime.